**Q: I assumed the MCP SDKs had a plug-in point for shared storage, so that tools waiting on user input wouldn't need custom code. Was that the case?**

Not when MCP proposal SEP-2322 was written (created 2026-02-03). The proposal reported that the MCP SDKs had no special hooks for integrating a storage layer, which made it very hard to write in-line code through the SDKs. It counted this among the drawbacks of sharing a persistent store across server instances to match an elicitation response with its tool call: the tool implementation itself needed special behavior to integrate with that store. This describes the SDKs at that time. SEP-2322 is Final and kept as a historical record, and the current MCP specification is the authority on requirements.